To check what a word or concept means in the context of Claude or language models, a developer needs a vocabulary reference. Claude Platform has a page for that purpose, which covers the key terms and concepts used when working with Claude and with language models. The page sits at https://platform.claude.com/docs/en/about-claude/glossary and is known as the Claude Platform glossary.